**Q: How does the lead-finder skill in Anthropic's Small Business plugin decide which prospects come first?**

It ranks them with a weighted score. The lead-finder skill, part of the Small Business plugin in the anthropics/knowledge-work-plugins GitHub repository, uses this formula:

```
score = (fit x 0.4) + (signal x 0.4) + (reachability x 0.2)
```

Each component runs from 0 to 10. Fit is how closely a company matches the customer profile, signal is evidence that something is happening at the company right now, and reachability is how directly the owner can get to the decision-maker. The resulting score sets the order in which the business owner works through the lead list, and the skill treats that ordering as the main thing the list is for.